Priya keeps the books for a marketing agency and approves its software spending. A colleague wants to add a plugin to Claude for managing the agency's GoHighLevel chat bots and mentions that the same maker, MakeBox, has other GoHighLevel plugins the team may want later. Priya asks whether each one will need a plan of its own.

The listing for AI Agents for GoHighLevel, a MakeBox plugin in the Claude plugin marketplace, answers this directly: "One MakeBox plan covers all the tools and all MakeBox plugins for GoHighLevel." By MakeBox's description, then, a second MakeBox plugin for GoHighLevel falls under the same plan as the first. The tools covered are the ones the listing describes as more than 700 actions for contacts, conversations, calendars, deals, workflows, invoices, emails, social posts and more.